Recruiters rely on an assistant with 120 tools, all hidden until Claude looks them up. Most conversations involve finding a candidate, reading a job post or checking a calendar, and each of those begins with a lookup. The system prompt, meanwhile, never says that messaging or issue-tracking tools exist.

Two adjustments tune this use of the tool search tool in the Messages API. The first is to leave the 3–5 most frequently used tools non-deferred. Removing `defer_loading: true` from the candidate, job post and calendar tools puts their definitions in context from the start, with no search needed.

The second is a system prompt section that describes the available tool categories, since deferred definitions stay out of context until a search finds them. A short line does it, for example: "You can search for tools to interact with Slack, GitHub, and Jira."